Sometimes the code that starts a Claude Managed Agents session should state which version of the agent it means, and sometimes the agent's ID is enough. Ruby supports both cases in one beta method. A bare `agent.id` covers the simple case, while a hash names the version explicitly. Either value goes to `agent:` on `client.beta.sessions.create`, where it sits next to the environment ID and any async tools, resources or vaults. The agent has to exist before the call.

```ruby
session = client.beta.sessions.create(
  agent: {type: "agent", id: agent.id, version: agent.version},
  environment_id: environment.id,
  async_tools: {type: "enabled"},
  vault_ids: [vault.id]
)
```